**Q: What does "earliest removal" mean for a deprecated MCP feature?**

It is the point at which the feature first becomes eligible to be removed from the Model Context Protocol specification. SEP-2596 (Final, created 2026-04-17) defines it as the first specification revision released as Current on or after the minimum deprecation window elapses. That window is the number of months, normally at least twelve, that the feature must stay Deprecated, counted from the release of the revision that first marked it so.

The end of the window alone removes nothing; eligibility arrives with a revision release. Eligibility is also not a promise of removal: Core Maintainers execute removal at their discretion, and a feature may remain Deprecated much longer than the minimum.